**Doesn't Anthropic's BAA cover Claude Tag like its other services, so health data can go into Slack threads with it?**

No. Claude Tag, which is Claude working in your team's Slack channels, is not a HIPAA-eligible service under Anthropic's Business Associate Agreement (BAA). Do not submit protected health information (PHI) to it.

The requirement reaches beyond what people type into a thread. If anyone in your Slack workspace handles PHI, configure Claude Tag so that it cannot read, search, or connect to places that might include PHI. If PHI may be present in a workspace and you're on a Team plan, don't deploy Claude Tag in that workspace.